Gardeners ask a plant-care app everything from "when is sunset watering okay?" to multi-season crop rotation puzzles. Its developer has written a keyword filter that guesses which questions deserve reasoning, because on Claude Opus 4.7 she sees thinking tokens spent on easy ones.

Claude Opus 4.8 with adaptive thinking enabled makes that call itself. As launched on May 28, 2026, the model triggered reasoning only when a turn needed it, which wasted fewer thinking tokens than Claude Opus 4.7 at the same effort level. The behavior depends on adaptive thinking being enabled, and the comparison holds at equal effort. She can switch to `claude-opus-4-8`, enable adaptive thinking, and compare `usage.output_tokens_details.thinking_tokens` in Messages API responses, the count of billed output tokens that were extended thinking, before retiring her filter.